Anthropic's Enterprise AI Transformation Guide for Retail titles its second step "Launch a pilot." In Step 2, the guide advises retailers to choose projects that showcase AI's versatility across business functions and to start with applications that minimize risk while maximizing learning. The risks it names are damage to brand reputation and to customer satisfaction. The chosen pilots should also create momentum for enterprise-wide adoption. According to the guide, successful retail pilots deliver quick wins while building organizational capability and demonstrating a clear return on investment.